Devon maintained an open-source library and had two complaints about reviewing Claude Code's work. He had lost track of which actions he had allowed it to take, and kept a rough list on paper. He also squinted at long changed lines, trying to spot the one renamed variable.

Claude Code 0.2.26, released on April 2, 2025, answered both. It added a slash command, typed at the Claude Code prompt, for managing tool permissions:

```
/approved-tools
```

Tool permissions determine which tools Claude Code may use, so the command gave Devon a place to manage them instead of the paper list. The release also added a word-level diff display for improved code readability. A diff shows what an edit changes, and a word-level one marks the change by individual words, which made a small rename easier to see.